"The AI Investment Firm," Anthropic's guide, recommends that market making and high-frequency trading firms start with Claude in three areas: engineering, incident investigation, and post-trade analysis. The process it treats as distinctive to these firms is forensics over logs and tick data. The guide attaches a boundary as well: "Agents stay out of the latency-critical path."